**Design note: taking a tool search prototype toward production**

*Context.* Our assistant for internal microservices began as a copy of the Claude Cookbook recipe "Tool search with embeddings" (November 24, 2025): Python, the `anthropic` SDK, `claude-sonnet-5-5`, and the beta header `advanced-tool-use-2025-11-20`. Claude calls a `tool_search` tool, and our code finds matching tools with embeddings and returns them in the tool result. We chose the pattern because our case matches two that the recipe names: a domain-specific API with hundreds of endpoints, and a tool library whose growth has made manual curation impractical.

*Decision 1: store the embeddings.* They will be written to disk and reused. Sessions will stop recomputing them, and startup time should fall.

*Decision 2: cache popular definitions.* This is a separate cache with a separate purpose. It keeps frequently used tool definitions at hand so that fewer repeated searches are needed. The disk cache in Decision 1 saves work at launch, while this one saves work during use.

*Decision 3: rank with metadata.* Tool metadata can join the search ranking, and the recipe's examples are usage statistics, cost information and reliability scores. We will begin with reliability scores, because several of our services offer overlapping operations.

*Decision 4: test at our real size.* The cookbook demonstration deliberately runs on a small tool set. Its advice is to try hundreds or thousands of tools and observe how the pattern performs at production scale, so our acceptance test will load the full endpoint library instead of a sample.